## Calls with a file never arrive, or lack `upload`

When Claude's calls that set a file fail to reach an MCP server, or arrive without declaring `upload`, an edited schema is a possible cause. Claude expects five properties: a string `id` with `minLength` 1 and `maxLength` 128, string `name` and `mimeType`, an integer `size` with `minimum` 0, and a `digest` object that requires both `algorithm` (const `"sha-256"`) and a string `value`. The required list is:

```json
"required": ["id", "mimeType", "size"]
```

This is the file object of an `x-mcp-file` argument in the experimental `io.modelcontextprotocol/files` extension. Copy it unchanged so that Claude recognizes the argument.